Two sisters each run a café. One keeps her books in MYOB and is asked for her bank balance when she requests a cash picture; the other uses Xero and wonders what her connector holds by comparison.

The connector map of Anthropic's Small Business plugin records what each ledger connector holds. MYOB holds profit and loss (P&L), accounts receivable and accounts payable balances, sales totals and payment terms. It holds no bank or cash balances, no vendor or payee detail and no customer email addresses. A skill that needs those asks the owner or uses another source, and says so, which explains the first sister's question. Xero holds P&L, bank transactions, bills, invoices, aged receivables and the organisation record, and bill and invoice attachments are visible. These notes state what each connector holds and do not rank the vendors.